**When the network cannot permit `downloads.claude.ai`**

Some networks cannot let Claude Desktop on third-party (3P) fetch files from `downloads.claude.ai`, so the app has no way to download the VM workspace bundle or the Claude CLI binary there. The answer for such a network is the offline installer, which carries both. If the standard package is already on a device, moving to the offline package takes a dedicated set of steps: Windows has one procedure for replacing the standard package, and Linux has a separate one for switching between the two packages.